**Review Checklist for a Claude Code Plugin Command File**

Each item below comes from the plugin-features reference of the command-development skill in the plugin-dev plugin (`anthropics/claude-plugins-official`). `${CLAUDE_PLUGIN_ROOT}` is the environment variable that points at the plugin's own directory.

**The name.** It should describe an action, steer clear of common command names and hyphenate multiple words; adding the plugin's name as a prefix is worth considering for uniqueness. Names to flag include `/test`, which conflicts with a common name, `/run`, which is too generic, and `/do-stuff`, which describes nothing. The reference approves `/docker-compose-up` for clear purpose, `/mylyn-sync` for its plugin-specific prefix and `/analyze-performance` as a descriptive action.

**Paths to plugin files.** Every plugin-internal path should start with the variable:

```markdown
# Good
@${CLAUDE_PLUGIN_ROOT}/templates/foo.md

# Bad
@./templates/foo.md  # Relative to current directory, not plugin
```

**Files that may be absent.** A command should test for a file before loading it. With `allowed-tools: Bash(test:*), Read` in the frontmatter, the check is one line:

```markdown
!`test -f ${CLAUDE_PLUGIN_ROOT}/config.json && echo "exists" || echo "missing"`
```

The instructions that follow should load `@${CLAUDE_PLUGIN_ROOT}/config.json` when it exists and use defaults otherwise.

**Layout notes.** The command's Markdown should document the plugin's file structure in an HTML comment (`<!-- ... -->`). The reference's version opens with "Plugin structure:" and names the scripts, templates and config locations beneath `${CLAUDE_PLUGIN_ROOT}/`.